**Scheduled tasks in Claude Cowork**

A scheduled task runs a job on a recurring schedule. Create one in Claude Cowork by asking Claude to set it up or by opening Scheduled in the sidebar. This example logs what the `/ask-the-company` skill, an internal question-answering skill, couldn't answer:

```
Set up a scheduled task for every Friday at 4pm: list the questions /ask-the-company couldn't confidently answer this week, group them by topic, and write them to Platform/ask-company/gaps-<week>.md with a suggested owner for each.
```

If the task uses a folder on your computer, keep the computer on and awake with the Claude desktop app open so Claude can access it.